The `build-zoom-team-chat-app` skill in the Zoom plugin for Claude recommends three tools to developers of Zoom Team Chat integrations. The App Card Builder, at appssdk.zoom.us/cardbuilder, is a visual card designer. ngrok is listed for local webhook testing, and Postman is listed for API testing. The skill belongs to the partner-built Zoom plugin in Anthropic's `knowledge-work-plugins` repository on GitHub.